Keeping the prompt cache intact while Claude Sonnet 5.5 shifts to another effort level (how many tokens it spends) in mid-conversation is possible on supported platforms. An application that adjusts the level turn by turn has to run with adaptive thinking. Under `thinking: {"type": "between_tools"}`, the mode with no up-front thinking, effort is fixed for the conversation, and asking for a different level produces a 400 error. The mechanism for the cache-preserving change is a per-message `output_config` that carries the new `effort` value.